A patent and trademark partner has answered every onboarding question from memory and sees no reason to dig out his firm's templates and playbook as well. He asks why talking is not enough.

The ip-legal plugin in Anthropic's claude-for-legal repository takes a firm position. Its cold-start-interview skill, which writes a profile of the user's IP practice, tells Claude not to skip the practice documents. Its reasoning: "The interview tells you what they think their posture is. The documents tell you what it actually is. Both matter."

The documents requested are the portfolio list or IP management export, brand guidelines, cease-and-desist templates, the enforcement playbook and the open source policy. They can be shared as file paths, Google Drive links or IP-management record IDs. The skill tells Claude to read them, extract the actual positions, and note differences between what the lawyer stated and what the templates or playbooks require.